JSON-RPC responses never travel from client to server when a Model Context Protocol (MCP) client runs its server as a subprocess under specification version 2026-07-28; writing one is prohibited with a MUST NOT. Requests and notifications are the only message types the client sends, one per line. In the stdio transport, the stream that receives them is the server's standard input, `stdin`.